The regulatory-legal plugin in the anthropics/claude-for-legal repository can work with three kinds of integration: regulatory feed subscriptions, document storage (Google Drive, SharePoint, Box) and Slack. During setup, its cold-start-interview skill has Claude check which connectors the user has. Features that need a connector work when it is present, and a feature whose connector is missing falls back to a manual alternative instead of failing silently.